Priya runs a translation service built on Managed Agents, part of the Claude API. One session felt slow, and she wants to know which calls to the model took longest, how many tokens each consumed, and whether any failed.

The beta List Events endpoint holds that record. Each time a model request completes, the session emits a `span.model_request_end` event. She fetches these along with their start events:

```
GET /v1/sessions/{session_id}/events?types[]=span.model_request_start&types[]=span.model_request_end
```

On each end event, `model_request_start_id` is the id of the matching `span.model_request_start` event, so she can pair the two. The end event's `processed_at` is when the request completed, and the start event's `processed_at` is when it began. `model_usage` gives the token usage for that single request. `is_error` reports whether the request resulted in an error. It is a boolean or null, so her code allows for null.